After a two-hour planning workshop, a nonprofit's program coordinator named Tomás is left with a sprawling canvas of notes and clusters. His director wants a clean write-up, and he has only the link to the canvas.

That link is enough if the canvas is a Miro board and Tomás uses the Miro plugin for Claude Code. The plugin lets him point Claude at any board URL. Claude can then read the board's structure and content, summarize it, turn it into polished deliverables, or generate working code from the designs on it. Tomás needs the summary and the deliverable, so after connecting his Miro workspace he can begin with a prompt that the plugin's listing suggests, "Summarize the board [board URL]", putting his own link in the brackets. A developer colleague could use the same approach on a board of designs to get working code.